Jonas, a build engineer, sees two odd things with the plugin catalog that he hosts for Claude Desktop on 3P. Devices download plugins again after every nightly build, even when nothing was edited. Yet when he overwrote one plugin's zip by hand, nobody received it.

Both follow from what counts as a change in an unpinned plugin marketplace, one not fixed to a specific version. For a git marketplace, a change is a new commit. For a hosted `marketplace.json`, the catalog file, any changed byte counts. His nightly build stamps the time into that file, so every build looks like a new release, and he should keep timestamps out of it.

A new zip at the same URL goes unseen until `marketplace.json` changes. After publishing an archive, Jonas updates its `url` and `sha256` in the file.